**Q: I think I've set up my hook to auto-answer an MCP server's form in Claude Code, but how can I be sure it's my script doing the answering?**

Test it with debug logging turned on. Start Claude Code like this:

```bash
claude --debug
```

Then give Claude a task that makes the MCP server ask its question, such as a task that leads an `issue-tracker` server to request a project key. Two signs confirm that your `Elicitation` hook, the hook that runs when a server requests user input, answered the request. First, no dialog appears. Second, the debug log has a line that contains both `Elicitation resolved by hook:` and `accept`.